**Something the tester sees and Community users don't**

What a developer sees in Claude during testing can differ from what people get after installing the published connector. One case involves Community listings in the Connectors directory: their users aren't shown an element that was visible when the MCP server was added by URL as a custom connector. The element that remains hidden for them is the entry point of the connector's MCP App.